**Q: My exam has a state-specific day. Will the bar prep skill pick federal or state questions for me, and what happens if I don't choose?**

It is written to ask first. For students with a state-specific exam day (CA, LA, FL state essay, VA, NY Law Exam, etc.), the `bar-prep-questions` skill in the Law Student plugin of Anthropic's claude-for-legal repository tells Claude to weight some sessions toward state content. Claude is to ask whether the session should be MBE-style federal/majority rule, state-specific essay subjects, or mixed, and never to default silently to one.

If you say "mixed" or don't answer, the instruction is to generate a mix and label each question `[MBE / UBE default]` or `[CA-specific]` so you know which body of rules governs.